**Does Delete file protect files that other chats still use?**

*I assumed the Compliance API refuses to delete a Claude-generated file that's also used in another project, so I was going to loop over my collected `claude_file_` IDs without checking.*

It offers no such protection. Delete file removes the file even when another chat or project in your Claude Enterprise organization uses it, and a successful delete is permanent. Review the list before looping over it. The loop itself is right: pass each `claude_file_` ID, collected earlier from Get chat messages, to Delete file. You can run it before or after the chat is deleted. A file that is already deleted returns 404, which can happen when the file went away with its chat.